**Should I run `sudo rm data/tunnel-domain` and setup when the only bad `.env` is on a machine we added last week?**

No, skip both. For a Docker Compose Claude Enterprise MCP tunnel whose server certificate setup issues, removing the stored domain and rerunning setup aren't part of the fix when only an added host has the wrong domain or ID. The work concerns that host alone:

1. Correct `TUNNEL_DOMAIN` or `TUNNEL_ID` in its `.env`.
2. If the ID is new, store a connect token there, in `data/connect-token`. An Owner provides it from the correct tunnel's page.
3. Copy the first host's certificate to that host only.

The copy is the step that applies the change. Other added hosts don't receive the certificate. Finish by testing the tunnel with a tool call.